An engineer at a logistics company built a small server that screens uploads to Claude by sensitivity label. She was surprised to find spreadsheet text in its logs, since she had never enabled sending file contents.

The server is connected through Inference hooks, the Claude Enterprise feature that waits for your AI security server's allow or deny verdict. In the beta file checks, leaving **Send file content** off keeps content out of file frames (the per-file messages) only. **Check prompts and tool calls** is on by default, and the prompt frames it sends can hold text extracted from a file that the server allowed.

Turning **Check prompts and tool calls** off stops that text. The cost is coverage: the server then receives no members' prompts, no tool calls, and no text that an app puts in a message, so it checks none of them. Some organization types can't turn that switch off.